Two documented counts must exist before a team using Anthropic's Claude Code Migration Kit starts working through the items that its language port deferred. One shows every parity test passing, and the other shows the original suite re-run clean on the original code. Together they form the Step 6 done-gate, and the Step 6 report records them. Only after that gate, never in parallel with Step 6, does the team run the post-parity burndown prompt, stored as `prompts/06-post-parity.md` in the repository anthropics/code-migration-kit-with-claude-code.